Priya builds the help desk for an online furniture shop. She wants support staff to watch a shopper's browser during a checkout problem, and she assumes that only her staff will need credentials.

Both sides need them. The Cobrowse SDK authorization reference in the partner-built Zoom plugin, part of Anthropic's knowledge-work-plugins GitHub repository, says that Zoom Cobrowse sessions use JWT authentication. A JWT (JSON Web Token) is a signed token made of a header and a payload of claims. According to the reference, customers and agents both require JWTs. The customer is the person sharing a browser, and the agent is the support person viewing the session.

The reference also says where the tokens come from: they are generated server-side. Priya therefore has her backend create one JWT for the shopper and another for the support agent, and no token is generated in browser code.